**Gateway models that vanished from the picker**

Priya's platform team routes Claude Code through an Anthropic-compatible gateway by setting `ANTHROPIC_BASE_URL`. In early May 2026, developers saw the gateway's models in the model menu. After an update a few days later, they were gone.

Both observations match the release history. Claude Code 2.1.126 (May 1, 2026) made the `/model` picker list models from the gateway's `/v1/models` endpoint when `ANTHROPIC_BASE_URL` pointed at an Anthropic-compatible gateway. That discovery ran automatically in versions 2.1.126 through 2.1.128. Version 2.1.129 (May 6, 2026) made it opt-in.

To bring the list back on 2.1.129 or later, Priya has developers set the opt-in variable alongside their gateway URL:

```bash
export CLAUDE_CODE_ENABLE_GATEWAY_MODEL_DISCOVERY=1
claude
```

Running `/model` then shows the models from the gateway's endpoint.